**Q: Which PHP classes do I nest to get the `auto` policy onto my Claude Managed Agents tools, and does it create extra work elsewhere in my code?**

Three classes nest, all in `Anthropic\Beta\Agents` (SDK 1.0.0 or later). The policy goes into the default config as `permissionPolicy:`, and the default config goes into the toolset as `defaultConfig:`.

```php
BetaManagedAgentsAgentToolset20260401Params::with(
    defaultConfig: BetaManagedAgentsAgentToolsetDefaultConfigParams::with(
        permissionPolicy: BetaManagedAgentsAutoPolicy::with(),
    ),
    configs: [
        BetaManagedAgentsWebFetchToolConfigParams::with(enabled: false),
        BetaManagedAgentsWebSearchToolConfigParams::with(enabled: false),
    ],
)
```

It does add work. With `auto`, a tool call can pause for approval, so whatever code streams the session's events must respond to it. Send `deny` if nobody is watching the run, and never send `allow` to every paused call.